Over several months, an accountant named Wei uploaded a set of skills to his own account in his firm's Claude Team organization and never shared them. He was removed from the organization when he moved to a client site, and now he wants those skills back. He has started rewriting them from memory.

He doesn't have to. Removing a user from a Claude Team or Enterprise organization doesn't delete the skills they uploaded to their own account. Skills that were never shared stay on the account and remain recoverable. If the firm adds Wei back to the organization with the same email address, the skills reappear under Customize > Skills, and he can download them from there.